All the monitoring at a marina-management company is shell scripts and curl, with no SDK installed. The operator wants one script to show failed launches of the tide-and-berth briefing agent and another to pull up a single launch in full.

Claude Managed Agents records every trigger attempt of a scheduled deployment as a deployment run, and two raw HTTP endpoints expose these records. `GET /v1/deployment_runs?deployment_id=...&has_error=true` lists one deployment's failed runs. `GET /v1/deployment_runs/{deployment_run_id}` fetches one run by its `drun_` ID. The feature is in beta, and without an SDK the `managed-agents-2026-04-01` header has to be sent by hand:

```bash
curl -fsSL "https://api.anthropic.com/v1/deployment_runs?deployment_id=depl_01xyz&has_error=true" \
  -H "x-api-key: $ANTHROPIC_API_KEY" \
  -H "anthropic-version: 2026-10-21" \
  -H "anthropic-beta: managed-agents-2026-04-01"
```

The second script sends the same headers to a path such as `/v1/deployment_runs/drun_01abc124`.